**Q: I learn best by copying something that runs and then poking at it. Could you show me one whole request to Claude in Python?**

Here is the first request from the Claude Academy course "Building with the Claude API", which uses the `anthropic<1` and `python-dotenv` packages and expects `ANTHROPIC_API_KEY` in a `.env` file beside your notebook:

```python
from dotenv import load_dotenv
load_dotenv()

from anthropic import Anthropic

client = Anthropic()
model = "claude-haiku-4-5"

message = client.messages.create(
    model=model,
    max_tokens=1000,
    messages=[
        {
            "role": "user",
            "content": "What is quantum computing? Answer in one sentence"
        }
    ]
)
```

The call supplies all three required parameters: the model name, a 1000-token limit on the response, and a conversation made of one user message. To experiment, change the text in `content` and run the cell again.